# Handling the preserved-thinking 400 in Python

The Claude API can refuse a request with a 400 when a replayed `thinking` block follows history that was edited. Do not send the refused body again. There are two recovery paths.

**Path 1: drop the blocks.** Retry once with the beta `thinking-binding-controls-2026-08-01` and `thinking.block_binding.prefix_mismatch_behavior` set to `"drop_block"`. Persist that choice on the session record so that all later requests carry it, even after a process restart.

**Path 2: remove thinking yourself.** Take this path if the setting cannot be sent, if thinking is off, or if you removed a secret, personal data or injected text, since `"drop_block"` leaves that thinking in the stored history. The indexes below locate the block that the error names.

```python
THINKING = {"thinking", "redacted_thinking"}

def strip_invalid_thinking(messages, msg_index, block_index):
    roles = [m["role"] for m in messages]
    strip_all = "system" in roles or any(a == b for a, b in zip(roles, roles[1:]))
    start = (0, 0) if strip_all else (msg_index, block_index)
    for i, message in enumerate(messages):
        if isinstance(message["content"], list):
            message["content"] = [
                block for j, block in enumerate(message["content"])
                if not (block["type"] in THINKING and (i, j) >= start)
            ]
    return messages
```

The function removes the named block and every later `thinking` and `redacted_thinking` block. When the history contains `role: "system"` messages or consecutive messages with the same role, it removes all such blocks. Save the result so that the blocks stay out.

Treat Path 1 as a recorded stopgap rather than a permanent cover for a recurring edit. Run evals on your workload before relying on it, count the responses per session whose `input_transformations` includes a `prefix_binding_mismatch` entry, and fix the edit.